**Claude keeps following last quarter's setup**

Jun's team moved their mobile app to a new test runner weeks ago, yet Claude Code keeps suggesting the old test command. He corrects it each session before finding the cause: the project's notes for Claude still describe the old setup.

Those notes live in `CLAUDE.md`, which Claude Code prepends to every turn, so an outdated line gets sent with each message. Stale notes are worse than missing ones because they actively misdirect Claude.

The remedy is a regular cleanup. Every few weeks, Jun should read the whole `CLAUDE.md` file from top to bottom and delete two kinds of content: anything that is no longer true, and anything whose purpose he can't remember. The line about the old test runner falls in the first group. A cryptic warning that no one can explain falls in the second, and it goes too.